# The Zoom Video SDK in Unity: Scope and Session Lifecycle

Anthropic's knowledge-work-plugins repository on GitHub contains a partner-built Zoom plugin, a Claude plugin for planning, building and debugging Zoom integrations. One of its platform skills, kept at `partner-built/zoom-plugin/skills/video-sdk/unity/unity.md`, deals with the Zoom Video SDK (software development kit) in Unity projects.

The skill names three purposes. It is for integrating the Zoom Video SDK wrapper into Unity projects, for building custom video interaction experiences inside a scene, and for mapping session lifecycle and participant events into Unity's game loop and UI.

Its primary implementation path has five steps, and only the first happens outside Unity. The backend begins by generating a short-lived Video SDK token. Because the token comes from the backend, the skill lists a backend token endpoint among its prerequisites, and a team following this path needs that endpoint as well as the Unity project.

The remaining four steps belong to Unity. In the second step, Unity initializes the wrapper objects and their event bindings. In the third, it joins the session, supplying a session name and a user identity. The fourth step covers the session itself: Unity updates the scene and UI based on SDK callbacks. This is where the skill's third purpose shows up in practice, since the callbacks are what drive changes on screen. In the fifth and last step, Unity leaves the session and disposes of the wrapper resources cleanly, so the path that began with creating wrapper objects ends with releasing them.